**Shared files and lasting data in Claude Code plugin skills**

Skills inside a Claude Code plugin have two directory needs, each with its own variable. Caches, generated files and installed dependencies that have to last through a plugin update belong in the persistent data directory, reached with `${CLAUDE_PLUGIN_DATA}`. Scripts or files bundled with the plugin, such as a resource that several of its skills share, are found under the installation directory, reached with `${CLAUDE_PLUGIN_ROOT}`. Neither variable is substituted in a skill that isn't a plugin skill.